**Letting an AI security server authenticate verdict requests**

An AI security server that wants a fixed credential on each incoming verdict request from Claude Enterprise Inference hooks can get one through static headers, with a limit of 16. After they are saved, claude.ai lists their names alone, while the values stay encrypted and unreadable in the form. Editing even one header means typing all the values again before the save. These entries belong in the endpoint dialog box under **Custom request headers**.